Marisol runs a landscaping company and has watched ad money disappear before. She wants to know why an assistant helping with her campaigns should stop for approval so often instead of simply making changes.

The explanation sits in the ad-manager skill, part of Anthropic's Small Business plugin in the GitHub repository `anthropics/knowledge-work-plugins`. A skill is one of the plugin's 44 packaged workflows for Claude. Its reference file, `small-business/skills/ad-manager/reference/gotchas.md`, lists failure modes that waste an owner's ad budget, such as changing a budget by a percentage without stating the dollars or bundling several changes behind one approval. The file says every one of these mistakes "has a dollar figure attached in the real world," and gives that cost as the reason the skill gates execution so tightly. Marisol can read the file to see each mistake, why it matters, and paired bad and good examples.